An editor's auto-import offers two identically named request types to a developer working on a wine-cellar pairing app in Rust. The app is moving to a preview capability of Claude Opus 5.6, and the developer can't tell which suggestion to accept.

The `anthropic` crate, the beta Rust SDK for the Claude API, defines `MessageCreateParams` twice: in `anthropic::types::messages` and in `anthropic::types::beta::messages`. Most types in the beta module start with `Beta`, but this one doesn't, so the module path is what tells them apart. Calls through `client.beta().messages()` take the beta module's version, with messages built by `BetaMessageParam`:

```rust
use anthropic::types::beta::messages::{BetaFallbacksParam, BetaMessageParam, MessageCreateParams};

let params = MessageCreateParams::new("claude-opus-5-6", [BetaMessageParam::user("Hello")], 16000)
    .add_beta("server-side-fallback-2026-07-01")
    .fallbacks(BetaFallbacksParam::Default);
let message = client.beta().messages().create(params).await?;
```

The example enables server-side refusal fallbacks. The `add_beta()` call stays necessary, since setting a beta field doesn't add its header.